**Q: Isn't "administering Claude" basically just paying the bill and handing out keys?**

Spending is only one of four concerns. Whether you run a Claude Console organization (for building with the Claude API) or a Claude Enterprise organization (for using Claude apps such as claude.ai), administration for a company or team covers:

1. Who can use the organization.
2. What each member can do.
3. What the organization spends.
4. What happens to its data.

In a Claude Console organization, for example, members and their roles address the first two concerns, the Usage and Cost pages show the third, and data residency and data retention relate to the fourth. Writing code that calls Claude is a separate activity from administration.